**I reran last quarter's project report and the split changed. Aren't closed months frozen?**

The split by project isn't always frozen. In Claude Platform's Usage and Cost Analytics API (reports by project and project tag are in beta, header `analytics-usage-cost-2026-08-24`), a past month's split by project can be calculated again. The usage that can move is usage from before December 15, 2026 (UTC) that had no project assigned when it occurred. It can move into a project for the first time, into another project, or into the rows with no project.

Tag reports can shift as well. After a move, the usage takes the tag value that its new project had when the usage occurred. Usage that was assigned to a project when it occurred stays in that project.